# One Endpoint, Three Grant Types: Zoom Token Requests Compared

Three token requests in the Zoom plugin's Authentication Guide, part of Anthropic's knowledge-work-plugins repository, go to the same address: `https://zoom.us/oauth/token`. All are POSTs, and all send identical headers, namely `Authorization: Basic` with the base64 encoding of `clientId:clientSecret`, and `Content-Type: application/x-www-form-urlencoded`. What separates them is the body, where the `grant_type` parameter names the kind of request.

| Purpose | Method | Request body |
|---|---|---|
| Get a backend token | Server-to-Server OAuth | `grant_type=account_credentials&account_id={accountId}` |
| Exchange an authorization code | User OAuth 2.0 | `grant_type=authorization_code&code={authCode}&redirect_uri={redirectUri}` |
| Renew a user's access token | User OAuth 2.0 | `grant_type=refresh_token&refresh_token={refreshToken}` |

Each body depends on a different input. The first needs the account ID. The second needs the authorization code, which arrives after a user grants permission and Zoom redirects to the app's callback URL with `code` and `state` as query parameters. The third needs a refresh token.

Responses differ by one field. For Server-to-Server OAuth, the guide's sample contains `access_token`, a `token_type` of "bearer", an `expires_in` of 3600 seconds, and a space-separated `scope` string. The code-exchange sample repeats those and adds `refresh_token`:

```json
{
  "access_token": "eyJhbGciOiJIUzI1NiJ9...",
  "token_type": "bearer",
  "refresh_token": "eyJhbGciOiJIUzI1NiJ9...",
  "expires_in": 3600,
  "scope": "meeting:read meeting:write user:read"
}
```

That extra field is what an app later places in the `refresh_token` grant.